Anthropic's guide "The Founder's Playbook: Building an AI-Native Startup" makes two claims about how AI speeds up early startup work. The first concerns validation: cycles that used to take months now take afternoons. The second concerns prototyping: a working prototype no longer requires a co-founder with the right stack. What it does require, the guide says, is a clear problem and a few focused sessions with a coding agent.